`stop_reason: "tool_use"` in a Claude API response signals that Claude is calling a client tool, a tool that runs in the developer's application. The response contains one or more `tool_use` blocks describing the calls. The developer's code performs the operation, then makes a second request carrying a `tool_result` block, and Claude uses that result to answer the user's question.